**Briefing: the weekly deal review in the deal-tracker skill**

*Subject.* The deal-tracker skill in the investment-banking plugin of Anthropic's anthropics/financial-services repository includes a step that generates a summary for weekly team meetings.

*Starting it.* Preparing for weekly deal reviews is one of the skill's three stated uses, alongside managing a book of business and tracking process milestones. The phrase "weekly deal review" triggers it, as do "deal tracker", "deal status", "where are we on", "process update" and "deal pipeline". The plugin lists `/deal-tracker` as a command too.

*Per-deal content.* Claude is told to cover five items for every active deal: a one-line status update, the week's key developments, milestones coming in the next 2 weeks, blockers or risks, and next week's action items.

*Pipeline content.* A summary across deals gives total active deals by stage, deals at risk (missed milestones, stalled processes), new mandates or pitches in the pipeline, and closings expected this quarter.

*Action items.* One running list spans all deals. Each entry has an action, a deal, an owner, a due date, a priority of P0, P1 or P2, and a status of Open, Done or Blocked. The skill asks for specifics, warning that items lacking owners and due dates don't get done.

*Upkeep.* The tracker should be updated weekly at minimum, since the skill holds that "stale trackers are worse than no tracker". Deals with slipping milestones are flagged because early warning prevents surprises, and closed or dead deals are archived separately so the active view stays clean.